**A timeline of the dates attached to Claude Haiku 4.5**

Four dates describe this model, and each answers a separate question.

**Feb 2025: reliable knowledge cutoff.** Through this date the knowledge of Claude Haiku 4.5 is at its most extensive and reliable. It is the date to use when judging whether the model is likely to know a topic well.

**Jul 2025: training data cutoff.** This falls five months later. It is a different measure from the reliable cutoff and should not be quoted in its place.

**October 15, 2025: release.** Anthropic released the model on this day.

**October 15, 2026: earliest retirement.** Retirement will come not sooner than this date. The wording sets a floor and does not name a shutdown day. The lifecycle status is Active (legacy), and the model can still be called.

Placing the current lineup on the same line shows how far the reliable cutoff has moved:

| Model | Reliable knowledge cutoff |
| :-- | :-- |
| Claude Haiku 4.5 | Feb 2025 |
| Claude Haiku 5.5 | Jun 2026 |
| Claude Fable 5.2 | Jun 2026 |
| Claude Sonnet 5.6 | Oct 2026 |
| Claude Opus 5.6 | Oct 2026 |

A trivia app whose questions cover late 2025 lies beyond both Claude Haiku 4.5 cutoffs and inside the Claude Haiku 5.5 one. Claude Haiku 5.5 has replaced Claude Haiku 4.5 as the current Haiku model, Anthropic recommends considering the move, and a migration guide explains the differences. When comparing technical limits along the way, code can fetch the limits and capabilities of Claude Haiku 4.5 from the Models API.